**How to review spend limit increase requests in the Claude API**

The beta Spend Limits API of the Claude API has four endpoints for spend limit increase requests, all under `/v1/organizations/spend_limit_increase_requests`.

1. List the requests. The newest ones come first, because the list is ordered most recent first.

```
GET /v1/organizations/spend_limit_increase_requests
```

2. Retrieve a single request by placing its ID in the path.

```
GET /v1/organizations/spend_limit_increase_requests/{spend_limit_increase_request_id}
```

3. Decide on a request that is pending. Send a `POST` to the path ending in `/approve` to approve it, or to the path ending in `/deny` to deny it.

```
POST /v1/organizations/spend_limit_increase_requests/{spend_limit_increase_request_id}/approve
POST /v1/organizations/spend_limit_increase_requests/{spend_limit_increase_request_id}/deny
```

4. Account for automatic approvals. When a member's increase request was approved automatically, an automatic raise is set on the per-user limit, and the `BetaSpendLimitAutoRaise` object describes it. Anthropic reverts that limit some time after `expires_at`. The exception is a limit that is set to a different amount first, which Anthropic does not revert.

5. Check what the revert will do. The type `BetaSpendLimitAutoRaiseRevertsTo` has two variants. With `BetaSpendLimitAutoRaiseRevertsToAmount`, the member's earlier per-user amount is restored. With `BetaSpendLimitAutoRaiseRevertsToInherited`, the raised limit is removed, and an inherited limit applies to the member again.

The revert is not tied to the exact moment of `expires_at`. It happens some time after that point, so a raised limit can still be in place once `expires_at` has passed.